**Python SDK: list plugin shares. Do I write my own paging loop?**

No, iteration handles it. With the Anthropic Python SDK, call `client.organization.plugins.shares.list` with the plugin ID, then loop over the result. More pages are fetched automatically as needed.

```python
client = anthropic.Anthropic()

shares = client.organization.plugins.shares.list("plugin_01Mr2wP7sU3aJ8vX5cY6nS9t")

# Automatically fetches more pages as needed.
for share in shares:
    print(f"plugin_id: {share.plugin_id}")
```

Each share records someone the owner has shared the plugin with. This is part of the Claude Enterprise Plugins API and needs an Enterprise Admin API key with `read:plugins`. Pass a member-owned plugin's ID, because an organization-owned plugin returns `404`.